Chain of thought (CoT) prompting, which requests step-by-step reasoning before an answer, has three common implementations in Anthropic's article "Best practices for prompt engineering for 2026" (November 10, 2025). Basic CoT simply adds "Think step-by-step" to the instructions. Guided CoT lays out specific reasoning stages in the prompt. Structured CoT uses tags to separate the reasoning from the final answer, as in the article's donor-email prompt:

```
Think before you write the email in <thinking> tags. First, analyze what messaging would appeal to this donor. Then, identify relevant program aspects. Finally, write the personalized donor email in <email> tags, using your analysis.
```